One line in a fitness app's planning sheet reads "Claude usage: limited." The developer wrote it because the main feature is a weekly training recap, generated automatically from workout data with instructions that only the team writes. The app also has a chat tab where members ask Claude anything and read its replies.

A single label for the whole product won't do. On Claude Platform, every offering inside a product is classified on its own as promptable (customers give open-ended instructions and get open-ended output) or non-promptable (instructions, output, or both are reliably limited). The fixed recap is non-promptable, yet the open chat is promptable regardless. The sheet needs two rows. The split matters when the company offers its customers Enterprise Frontier Safeguards (EFS) or, on certain models, zero data retention (ZDR).